Reviewing 100% of transactions, grouping related expenses proactively, flagging policy concerns and supplying explanations with recommended actions are the jobs of one Claude-powered anomaly detection system, as Anthropic described it on October 30, 2025 in "Building AI agents for financial services". The system belongs to the financial platform Brex.